**Testing sign-up from your connector on the live listing**

The listing test for sign-up from your connector, part of the Sign in with Claude beta, checks the real user path after Anthropic turns on the **Continue with Claude** dialog box. Use a Claude account on a Free, Pro, Max, or Ultra plan that has neither your connector nor an account in your product, and a browser that isn't logged in to your product. Add the connector from your listing, click **Continue with Claude** in Claude's dialog box, and complete the connection. The pages should match the ones you saw on the connector's test page on claude.ai.